The 20-entry roster cap in Claude Managed Agents multiagent sessions (beta) counts listed agents only. A roster is the set of agents a coordinator agent may delegate to, and each one can be spawned many times. The Python SDK value below uses two entries, where `extractor` and `verifier` are agents created earlier, yet the coordinator could spawn the extractor for ten separate documents. Those spawns are bounded by a different limit: 25 child threads per session, idle ones included.

```python
multiagent={
    "type": "multiagent_20261001",
    "subagents": {"type": "enabled",
                  "predefined_agents": [extractor.id, verifier.id],
                  "inline_agents": {"type": "disabled"}},
    "workflows": {"type": "enabled"},
}
```